`Anthropic.Beta.BetaMessageParam[]` types the history in a Claude TypeScript SDK chat loop that uses compaction, the beta that summarizes earlier context server-side on Fable / Mythos 5/5.1/5.2, Opus 4.6+ and Sonnet 4.6+. Each call pushes the user message, sends the request, stores the full content and returns the first text block.

```typescript
import Anthropic from "@anthropic-ai/sdk";

const client = new Anthropic();
const messages: Anthropic.Beta.BetaMessageParam[] = [];

async function chat(userMessage: string): Promise<string> {
  messages.push({ role: "user", content: userMessage });

  const response = await client.beta.messages.create({
    betas: ["compact-2026-01-12"],
    model: "claude-opus-5-6",
    max_tokens: 16000,
    messages,
    context_management: {
      edits: [{ type: "compact_20260112" }],
    },
  });

  messages.push({ role: "assistant", content: response.content });

  const textBlock = response.content.find(
    (b): b is Anthropic.Beta.BetaTextBlock => b.type === "text",
  );
  return textBlock?.text ?? "";
}
```